The Google Workspace SSO/SCIM email mismatch is a Claude access problem in which SCIM provisioning and SAML single sign-on (SSO) send different email values for the same person. It applies to Claude Enterprise plans and to Console organizations that use SCIM provisioning. Team plans are outside its scope: they don't have SCIM provisioning, so the scenario of a SCIM email disagreeing with an SSO email does not apply to them.